No overlaps, nothing running off the page, proper margins inside the canvas boundaries, and breathing room with clear separation between all text and graphics: these layout rules hold whether the type in an artwork is large or small. They are treated as non-negotiable for professional execution in the instructions Claude follows under canvas-design, a skill for PDF and PNG art in Anthropic's anthropics/skills repository.